The owner of a small packaging firm knows which manufacturer she wants as a customer, but she has only a general inquiries address that nobody seems to read. She needs the person who actually buys packaging, and a direct way to reach them.

One stated use of the RocketReach connector for Claude is to find the right person at a company and get that person's email address and phone number. RocketReach, available through the Claude marketplace, finds verified work emails and phone numbers inside the conversation, drawing on what its listing describes as 700M+ professional profiles. After adding it to Claude, she can name the manufacturer and describe the role she is after, such as whoever handles purchasing. The connector's tools include `person_search` and `person_lookup`.